Having deployed a managed settings file meant to force the company login in Claude Code, Martín wants to see it turn someone away. Testing with a colleague who is already signed in to the organization wouldn't show that.

He picks a developer who has never signed in, or one who has run `claude auth logout`, and asks them to run `claude`. If the requirement works, Claude Code prints `This computer's managed settings require a sign-in to Anthropic` and exits. Should Claude Code start instead, Martín checks two things: that the installed version is 2.1.336 or later, and that developers' accounts can read the managed settings file. The test matters because Enterprise Admin Console settings apply only to developers who are signed in, and the console alone can't require that.